Mei builds a desktop tool that drives Claude Code on customers' machines, where many different releases are installed. To decide what her tool can rely on, she keeps a growing list of "if the version is at least this" checks.

Claude Code offers a direct answer. In the `stream-json` output of a non-interactive `claude -p` run, the `system/init` event reports session metadata and carries an optional `capabilities` array. Its strings name the protocol behaviors that the running Claude Code version implements, such as `interrupt_receipt_v1` or `interrupt_cancel_queued_v1`.

Mei should feature-detect by testing whether the string she needs is in `capabilities`, instead of comparing version strings. Her code should ignore any values it doesn't recognize. Because the array is optional, it also has to cope with a `system/init` event that has no `capabilities` key.